Each Monday, a maintainer of an internal dashboard opens claude.ai/code and types the same request for Claude to review the repository. She keeps a calendar reminder so she won't forget, and she also wishes some work would begin when things happen on GitHub.

Claude Code cloud scheduled tasks replace the reminder. They automate work in three ways: on a schedule, via API call, or in response to GitHub events. Her weekly request suits the schedule option. Work tied to repository activity suits the GitHub events option, and another system could start work through the API call option.

If a run of a cloud scheduled task fails to start because the environment's setup script failed, she fixes the cause and clicks **Run now** on the task's detail page instead of starting a new session.